During code review, someone spots `https://acme.okta.com/oauth2/v1/token` in an orchard's harvest-report generator. The author's plan is to fetch a token there and swap it for access to the Claude API.

The reviewer flags the URL because no authorization server ID appears in its path. That form is the token endpoint of the Okta org authorization server. Okta publishes no signing keys for tokens that this server issues directly, so external parties cannot validate them. Workload Identity Federation, the feature that exchanges an Okta JWT for a short-lived Anthropic access token, therefore cannot use them.

The fix is to request the token from an Okta **custom authorization server**. The built-in `default` server counts as one, with the issuer path `/oauth2/default`. Custom authorization servers require API Access Management, so the author should confirm that it is enabled in the Okta organization.